**I signed in and restarted Claude Desktop. How can I tell that it's really using our Enterprise Admin Console configuration?**

Check two places in the app. Open the account menu at the bottom of the Claude Desktop sidebar, which should show your organization's name. Then go to **Settings > Privacy**, which should name your organization's inference provider, the service that receives the app's model requests. When both appear, the Enterprise Admin Console setup has worked on that device. If either is missing, move on to troubleshooting. **Help > Troubleshooting > Generate Diagnostic Report** shows where the app read its configuration from.